Whether the roles on an Enterprise Frontier Safeguards (EFS) S3 bucket accept Anthropic's calls for one customer or for a whole organization depends on a string presented when a role is assumed. A CloudFormation stack deployed with a `UserProfileId` (a customer's ID starting with `uprof_`) expects `anthropic-efs:${OrganizationId}:${UserProfileId}`. A stack with that parameter left empty expects the shorter `anthropic-efs:${OrganizationId}`, built from the Anthropic organization id alone. The template chooses between them with its `HasUserProfileId` condition and checks the result as `sts:ExternalId`.